**Q: My understanding is that the Zoom Plugin for Claude ships a single MCP server that handles everything in Zoom. Is that right?**

No, it bundles three. The partner-built Zoom Plugin in Anthropic's `knowledge-work-plugins` repository defines three connectors, which are MCP servers that give Claude live tool access:

- `zoom-mcp` covers meetings, recordings, summaries, and meeting assets.
- `zoom-docs-mcp` covers Zoom Docs creation, retrieval, and Markdown-based document workflows.
- `zoom-whiteboard-mcp` covers Whiteboard-specific workflows.

All three are defined in the plugin's `.mcp.json` file. Each connector has its own endpoint and its own environment variable for a bearer token.